`schema_enforcement_failed` carries a strict instruction for Claude Messages API callers: discard the response, and don't run its tool calls. It is one of the values of `stop_reason`, the field that reports why Claude stopped generating, and it occurs only in rare cases, when the output doesn't match your schema. Compare `tool_use`, where running the tool and returning the result is the expected step. Under `schema_enforcement_failed`, any tool calls present in the content are thrown away along with the rest of the response.